**Checking whether an invalid tree removed a Claude Code mod's band row**

A mod draws above the Claude Code prompt by returning a tree from its `ui.render` hook, and a tree that fails validation leaves the mod's row missing even while other mods' rows show. To confirm this cause, write a debug log by starting the session with `claude --debug`, find the line that reports the failure, and correct the problem it describes. The lines to look for contain `does not validate` or `ui.render hook skipped`.